**Settings > Readiness in Claude for Government**

Settings > Readiness is the navigation path to the Readiness page in Claude for Government. An organization owner follows it inside the organization admin portal: open **Settings**, then choose **Readiness**. The page that loads shows what the organization still needs before its members can use Claude, together with where each of those items gets resolved.